**Is there an `"auto"` or `"all"` option for `fallbacks`? And why was my list of five models rejected?**

*Trying out the server-side fallback beta on the Claude API.*

Neither string exists. The `fallbacks` field accepts two forms: the string `"default"`, or a list holding three entries or fewer. Send `"auto"`, `"all"` or any other string and you get a 400 `invalid_request_error`:

```text
fallbacks: Input should be a valid array
```

Your five-model list hit the length limit, which is also a 400, with `{count}` filled in by the number you sent:

```text
fallbacks: List should have at most 3 items after validation, not {count}
```

Trim the list to three entries, or send `"default"` with the `server-side-fallback-2026-07-01` beta.